FFmpeg 7.0.2 appears in the third-party notices of Anthropic's anthropics/skills GitHub repository as a component licensed under the GNU General Public License v3.0. Its copyright line is "Copyright (c) 2000-2024 the FFmpeg developers". The notices also give the location of its source code: https://ffmpeg.org/releases/ffmpeg-7.0.2.tar.xz. The GPL text is reproduced directly after the entry.